`inferenceModels` is a required key when Claude Desktop on 3P uses Microsoft Foundry as its inference provider. It must be set to a list of Microsoft Foundry deployment names. It is needed in addition to the connection settings, which are `inferenceProvider` set to `foundry`, the resource name in `inferenceFoundryResource`, and exactly one credential source.